**Why the original store is no smaller after consolidation**

A developer who consolidates a crowded Claude Managed Agents memory store (beta) may look at it afterward and find the same fragmented memories as before. That outcome is expected. Consolidation does not rewrite the existing store; it writes to a different, new store. The benefit arrives once sessions are pointed at that output store, after which the old one can be archived or deleted. The feature that works this way, producing a second store and leaving the first unmodified, is the dreaming session.